Tomás freelances for four clients and wants short answers and one commit message format in all of their repositories. So far he has copied those preferences into each project's instructions, where they clutter files that other people also read.

Claude Code has a global instruction file for this: `~/.claude/CLAUDE.md`. It is loaded at session start in every project on the machine, alongside the project's own `CLAUDE.md`, which holds the instructions specific to one repository. The global file is meant for preferences that apply everywhere, such as response style, commit format and personal conventions.

There is one caution. If the global file and the project file conflict, Claude may follow either one. When a client's `CLAUDE.md` prescribes a different commit format, Tomás can't count on either version winning, so he keeps the global file to preferences that really do hold everywhere.